**Clickable issue and review IDs in Claude Code**

When issue IDs or review IDs show up in Claude Code's output, they can be offered as clickable links beneath the input box. Only two locations can configure this behavior, user settings and organization-deployed managed settings, so a project or local settings file is the wrong place for it. The key is `footerLinksRegexes`.